**Q: I run Claude Code's self-hosted Agent Proxy under systemd on a VM. I planned to put my tokens in `Environment=` lines and edit them to rotate. Is that fine?**

No. Keep secret values out of the unit's `Environment=` lines. In the proxy's secrets file, point each entry's `material` field at `file:<path>`, or use `env:<NAME>` with an `EnvironmentFile=` that is owned by root with mode 600. systemd can change values in that file when they contain backslashes or quotes, so reserve `env:` for simple tokens.

Rotation also differs between the two. The proxy reads a `file:` value on every request, so a new value applies without a restart. It reads an `env:` value only at start, so a changed variable needs a proxy restart.